You have sent the beta header `anthropic-beta: experimental-claude-tag-2026-10-21`, yet even an unfiltered list of your workspaces comes back `404`. At that point the remaining explanation is about the organization rather than the request: the Claude Tag API isn't enabled for it, and in that state no endpoint responds with anything but `404`. Availability of this beta is restricted by organization type, so verify that yours is a Claude Enterprise organization.